# How to delegate work to Claude Code subagents: three patterns

A Claude Code subagent runs a task in its own context window and returns its result to the main conversation. You can request one in plain language, using any of these patterns.

## 1. Isolate noisy work

Test runs, documentation fetches, and log processing can consume a great deal of context. Handing them off is among the most effective uses of a subagent, because the bulk of the output stays with the subagent and only the relevant summary comes back.

```text
Use a subagent to run the test suite and report only the failing tests with their error messages
```

## 2. Investigate in parallel

When questions don't depend on each other, have several subagents work at once. Each explores its own area, and Claude then synthesizes what they found.

```text
Research the authentication, database, and API modules in parallel using separate subagents
```

Mind the cost. Every subagent's results land in your main conversation, so many detailed reports can use significant context, and each subagent also spends its own tokens while running.

## 3. Run steps in sequence

For a multi-step workflow, chain subagents. One finishes and reports to Claude, and Claude passes the relevant context on to the next.

```text
Use the code-reviewer subagent to find performance issues, then use the optimizer subagent to fix them
```

## Know when to stop using subagents

If the work has to keep running in parallel, or won't fit in a single context window, move it out of subagents. Run it in separate Claude Code sessions and let Claude carry findings from one session to another.